To support both Windows and Mac laptops, a retail chain's endpoint administrator wrote two entries in Claude Desktop's `managedMcpServers` list, both named `inventory`, each with a different launch command. After rollout, none of the managed servers started, not even unrelated ones, and plugins' MCP tools were blocked.

The Claude Desktop v5.1231.0 (2026-11-10) notes stated that each server must be kept in one entry. Two entries with the same name make the whole list unreadable, so no managed server starts and plugins' MCP tools are blocked.

He merges the two into a single `inventory` entry and puts the per-system commands in `platformOverrides` under `win32` and `darwin`. From v5.1231.0 such a local entry can omit its own `command` and runs only on the systems given one. Older versions drop an entry without its own `command`, so all devices need the update first.